Getting AI meeting Q&A from disabled to running takes two steps in the Zoom Meeting SDK for Windows example of the partner-built Zoom plugin. Both steps share one condition: the handler pointer must exist and its `IsForRequest()` must be false. When the feature is supported but disabled, `onQueryStateSupportedButDisabled` supplies an `IMeetingEnableQueryHandler`, on which the example calls `EnableQuery()`. When it is enabled but not started, `onQueryStateEnabledButNotStarted` supplies an `IMeetingStartQueryHandler`, whose method for starting AI Query is `StartMeetingQuery()`.

```cpp
// inside onQueryStateEnabledButNotStarted(IMeetingStartQueryHandler* pHandler)
if (pHandler && !pHandler->IsForRequest()) {
    pHandler->StartMeetingQuery();
}
```